A URL pattern on an Anthropic Directory listing supports MCP servers with per-customer URLs, such as `{tenant}.mcp.example.com`, where each Claude user enters their own URL when connecting. This choice limits the authentication options available to the server. A developer weighing a URL pattern for a Claude connector should check that constraint against the authentication the server needs before submitting. The same choice also makes the **Verified** label a requirement for publishing the listing.